A migration checklist for web tools going from Messages API server tools to Claude Managed Agents has four items. Relocate the site filters from each request to a single configuration on the agent. Trim any list longer than 64 domains. Strip paths from the domains used for fetching. Drop `max_uses`, `citations` and `cache_control`, which the Managed Agents tools do not offer. No renaming is needed for the filters themselves, since `web_search` and `web_fetch` in Managed Agents still call them `allowed_domains` and `blocked_domains`.